**Retrying after a rejected bucket attach**

Before you resend a failed attach, find out whether part of it was saved and why it failed. For Enterprise Frontier Safeguards customer-owned storage (beta), the error's `message` answers the first question: unless it lists saved changes, a failure with a documented attach code has changed nothing. The cause might be a bucket that isn't activated or Anthropic Human Review still being on. The Admin API reports that cause, for example `storage_not_attachable`, in `error.details.error_code`.